**Q: I paused a deployment through the Claude API beta. To undo that I call `/resume` on it, don't I? And can I trigger a run right away?**

The action that reverses a pause is named `unpause`, not `resume`. Triggering a run immediately has its own endpoint, called Run Deployment Now. All three actions are `POST` requests to a subpath of the deployment, where `{deployment_id}` is the deployment's ID:

```http
POST /v1/deployments/{deployment_id}/run       # Run Deployment Now
POST /v1/deployments/{deployment_id}/pause     # Pause Deployment
POST /v1/deployments/{deployment_id}/unpause   # Unpause Deployment
```

In your case, send `POST` to the `/unpause` path to lift the pause. The `/run` path is the one for an immediate run.